**Keeping Claude Code's file edits inside the project**

Claude Code has three tools that are affected by the setting `permissions.blockWritesOutsideWorkingDirectories`: Write, Edit, and NotebookEdit. Once the setting is in place, each of these tools refuses a path that lies outside the working directories, so all three stay inside the project. Anthropic's changelog introduced the feature under the headline "Claude Code's file tools can refuse edits outside your working directories."

The refusal does not depend on how permissions are otherwise configured for a session. It holds in every permission mode, which means that switching from one mode to another does not give Write, Edit, or NotebookEdit access to outside paths while the setting is set.

The boundary is drawn around those three tools and no others. Shell commands, MCP tools, and hooks are not covered. The setting therefore limits where the three named file tools may write, and it does not limit every route by which a file could be changed during a Claude Code session.

Writing was not the first kind of file access to receive such a control. At the time Anthropic announced `permissions.blockWritesOutsideWorkingDirectories`, Claude Code already had a matching setting for reads. The newer setting added the counterpart for writes made by Write, Edit, and NotebookEdit.